Calling `slack_channels.create` in the Claude Tag API (beta, Claude Enterprise only) sets up a Slack channel for Claude and returns the channel. Its `slack` object holds `workspace_id` and `channel_id`; the channel ID is in the channel's details in Slack. Its `settings` object holds the values to store. In the Python SDK:

```python
import anthropic

client = anthropic.Anthropic()

channel = client.beta.organization.claude_tag.slack_channels.create(
    slack={"workspace_id": "T01ABCD2EFG", "channel_id": "C05HJKL6MNP"},
    settings={"instructions": "Answer in the language of the question."},
)
print(channel.id)
```

Warning: for a channel that is already set up, the call replaces the settings that you send and keeps the others.